`BetaManagedAgentsManagedMemoryStoreBackend` is the object that the backend type `BetaManagedAgentsMemoryStoreBackend` is defined as in the beta Memory Stores API of Claude Managed Agents for Amazon Bedrock. A backend specifies where a store's memories are kept. With this one, the service manages the memories, the user supplies no S3 bucket, and nothing is mounted in the sandbox. Its `type` value is `"managed"`.

```
BetaManagedAgentsMemoryStoreBackend = BetaManagedAgentsManagedMemoryStoreBackend
type: "managed"
```